**Q: Does Claude in Word only rework what's already on the page? I need one more item in my risks section, and my terminology is all over the place.**

Claude for Word, the add-in that brings Claude into Microsoft Word, can be asked to write new content and to standardize terminology as well as to rework existing prose. For the missing item, a prompt like "Add a fourth risk addressing customer concentration" states what to add and what it should cover. For the wording problem, use "Define this term and use it consistently throughout."

A terminology change can touch many places in a document. Tracked changes mode records every edit as a revision in Word's review pane, and you should always review those revisions before accepting them.